Is it safe to assume that a minor upgrade of the Anthropic TypeScript SDK breaks nothing? Not entirely. A minor release might alter type definitions so that code stops type-checking while its runtime behavior is intact. It might rework an internal that was technically public yet never documented or meant for outside use. It might also include a change judged unlikely to affect the vast majority of users. These three cases are the stated exceptions to SemVer, the versioning convention that `@anthropic-ai/sdk` generally follows while treating backward compatibility as a serious commitment.